`permission_policy` can appear at both levels of `agent_toolset_20260401`, the built-in toolset of Claude Managed Agents, which allows a mixed setup. Below, `default_config` puts the tools under `auto`, so the server evaluates each call. The `bash` entry in `configs` replaces that with `always_ask`, pausing shell commands until you approve them. The last two entries keep `web_fetch` and `web_search` off.

```json
{
  "type": "agent_toolset_20260401",
  "default_config": {
    "enabled": true,
    "permission_policy": { "type": "auto" }
  },
  "configs": [
    { "name": "bash", "permission_policy": { "type": "always_ask" } },
    { "name": "web_fetch", "enabled": false },
    { "name": "web_search", "enabled": false }
  ]
}
```